**Approving each plugin version before devices receive it**

Suppose your Claude Desktop on 3P configuration installs plugins automatically because a marketplace entry's `installationPreference` is `"auto_install"` or `"required"`. Users are not asked, and the hooks and programs in those plugins run on each device. The person who can edit the marketplace, or who operates its server, therefore chooses what every device runs unless the version is fixed. The control that gives an administrator approval over each version is the pin. Set `ref` to a full commit SHA for a git marketplace, or set `manifestSha256` for a `url` marketplace.